A freelance translator on Claude's Max plan wants Claude to look up terms in an online glossary tool. The tool's vendor emailed him an access key, but the setup screen in Claude shows a different way of logging in already selected, and he wonders whether to leave it.

He is adding a custom connector, which links Claude to a remote MCP (Model Context Protocol) server. On Pro and Max plans, Claude detects an option under Sign-in method during setup. The person adding the connector should check that option and change it if the server needs something different. There are three choices: "OAuth," "API key," and "No sign-in." Because this vendor's server expects the key he was sent, the translator switches the selection to "API key" before he finishes the form and clicks "Add."